**Q: My understanding is that in the device example of the protocol template in Anthropic's clinical-trial-protocol skill, the sponsor gets 10 working days to report its evaluation of an unanticipated adverse device effect. Have I got that right?**

Yes. In the device-protocol example text of `FDA-Clinical-Protocol-Template.md` (anthropics/healthcare repository), the study sponsor is responsible for evaluating an unanticipated adverse device effect. It must report the results within 10 working days, counted from when the sponsor first receives notice of the effect. The report goes to the Food and Drug Administration (FDA), to all reviewing Institutional Review Boards (IRBs), and to participating investigators. The obligation continues afterwards: the sponsor submits whatever additional reports concerning the effect the FDA requests.